**Per-tool settings and resolved defaults for agent tools**

Settings for the agent tools of a Managed Agents agent on Amazon Bedrock are reported in two places. The resolved default configuration is in `default_config`, while configurations for individual tools are listed in `configs`. Terraform can read both but set neither here, since they are read-only. Together they form `tools.agent_toolset_20260401` in the `anthropic_beta_bedrock_agent` data source of the public-beta Anthropic Terraform provider.

```
tools.agent_toolset_20260401: configs, default_config
```